At a hospital supply distributor, Aisha is exporting the membership of a large access group. Her first request returned one batch of people. She tried running it again to get the next batch, but an identical request doesn't move her forward in the list.

Moving ahead in List RBAC Group Members, a beta organization endpoint of the Claude API, is the job of the optional `page` query parameter. It is a string, and its value is the `next_page` token from the previous response. Aisha copies that token into her second request:

```bash
curl "https://api.anthropic.com/v1/organizations/rbac_groups/$RBAC_GROUP_ID/members?page=eyJjdXJzb3IiOiAicmJhY19ncm91cF8wMSJ9" \
    -H 'anthropic-version: 2026-10-21' \
    -H "Authorization: Bearer $ANTHROPIC_API_KEY"
```

Her first call needs no `page` value, since no earlier response exists. An RBAC Group is a role-based access control group, and the RBAC Groups API serves Claude Enterprise organizations only.